`remotes` and `packages` are two top-level arrays in an MCP Registry `server.json` that supports both remote and non-remote installation. In this listing for a Model Context Protocol (MCP) email server, the first array holds a Streamable HTTP endpoint and the second holds an npm package at version `1.0.0`. Breaking changes may occur while the MCP Registry is in preview.

```json
{
  "$schema": "https://static.modelcontextprotocol.io/schemas/2025-12-11/server.schema.json",
  "name": "io.github.username/email-integration-mcp",
  "title": "Email Integration",
  "description": "Send emails and manage email accounts",
  "version": "1.0.0",
  "remotes": [
    {
      "type": "streamable-http",
      "url": "https://email.example.com/mcp"
    }
  ],
  "packages": [
    {
      "registryType": "npm",
      "identifier": "@example/email-integration-mcp",
      "version": "1.0.0",
      "transport": {
        "type": "stdio"
      }
    }
  ]
}
```